`generate_tool_call_response()`, spelled `generateToolResponse()` in other SDKs, gives code on the Claude SDK tool runner (beta) a look at a tool result before Claude receives it. The runner is the helper that automates the loop of API calls and tool execution. Inspecting the result lets you catch an error, then stop the run early or handle the failure yourself. The runner also allows the result to be mutated before it goes back, for example by transforming the output or attaching `cache_control` for prompt caching.